Halfway through a wedding seating chart, the planner remembers that two cousins shouldn't share a table. Her app also has a timer that sends Claude "please continue" every minute, which a developer added as insurance.

The chart is an outcome in Claude Managed Agents (beta): the agent iterates while a grader scores the work against a rubric. The planner's note fits steering, which is allowed but optional. The app sends it as a `user.message` event mid-outcome to nudge the direction. The timer should be removed, since the agent already works until a terminal result and "keep going" prompts shouldn't be sent.

Steering has exceptions. A session waiting on the client (`stop_reason: requires_action`) or paused at its budget (`budget_reached`) answers a steering `user.message` with a 400. With async tools, the message is usually accepted at `requires_action`.